A batch of Claude API calls in GitHub Actions may keep going past the lifetime of its federated Anthropic access token. At refresh time, the Anthropic SDK reads the JWT file again, and a GitHub token saved at the start of the job has roughly a 5-minute life. The fix under Workload Identity Federation (WIF) is to fetch new GitHub tokens during the run, either by rerunning the fetch step periodically or by looping it in the background. Fresh tokens can be requested at any point, since `ACTIONS_ID_TOKEN_REQUEST_URL` stays valid for the entire job.